The Zoom plugin for Claude, in `anthropics/knowledge-work-plugins`, works standalone from the skills bundled with it. Its README says the plugin gets "supercharged" when Claude can also use the bundled Zoom MCP servers, which are defined in the plugin's `.mcp.json` file. For a description of these connectors, the README points to a separate file named `CONNECTORS.md`.